According to the `procedure-coding` skill in Anthropic's anthropics/healthcare repository, certain injectable drugs given during a hospital outpatient encounter carry their own pass-through code, a HCPCS Level II C-code. To find them, the skill tells Claude to scan the medication-administration record or the nursing notes for IV-push or infusion drugs given during the stay, and to match each one by drug name.